When tests break, a developer can ask for the reason and the repair in one line: "the tests in [file] are failing — figure out why and fix it." When the evidence is a stack trace, the wording should insist on the real cause: "here's the stack trace — find the root cause, don't just paper over it." These two requests are the debugging templates for Claude Code that appear in Anthropic's Claude Code communications kit, under the tasks "Fix a bug" and "Debug a stack trace."